A Go program that dispatches Claude Managed Agents self-hosted sessions to containers walks through queued work items with three poller methods: `Next()` to move through items, `Current()` to get the item, and `Err()` to check for an error.

```go
for poller.Next() {
	item := poller.Current()
	_ = item // launch a container for session items
}
if err := poller.Err(); err != nil {
	// handle the error
}
```

That `poller` value comes from `environments.NewWorkPoller(ctx, client, environments.WorkPollerOptions{...})` in the Anthropic Go SDK. Its options cover `EnvironmentID`, `EnvironmentKey`, `BlockMs`, `ReclaimOlderThanMs` and `Drain`, plus `AutoStop: param.NewOpt(false)` when the launched container issues the stop call.